One runbook at a language-tutoring marketplace must cover two MCP tunnels in Claude Enterprise: a Kubernetes install made with Helm and a single-host install on Docker Compose. The author hoped that one diagnostic line would show how either tunnel client reaches Anthropic.

The inner command has the same shape, `/tunnel-client doctor --config <path>`, but both the config path and the wrapper change. On Helm, the file is `/etc/tunnel-client/config/tunnel-client-config.yaml`, and `<pod>` is replaced with each pod's name:

```bash
kubectl -n mcp-tunnel exec <pod> -c tunnel-client -- \
  /tunnel-client doctor --config /etc/tunnel-client/config/tunnel-client-config.yaml
```

On Docker Compose, the file is `/etc/tunnel-client/config.yaml`, and the command runs from the deployment directory:

```bash
docker compose exec tunnel-client /tunnel-client doctor --config /etc/tunnel-client/config.yaml
```

The runbook therefore needs two entries. It should also note that a Helm install with another install name puts that name where `mcp-tunnel` appears.